On first launch, a setup wizard for a hostel's guest-messaging agent knows nothing about what has been uploaded, so it holds no identifiers. Its developer needs to work out which requests the wizard can make from that empty state.

The uploads are custom skills, instruction packages attached to a Claude Managed Agents agent and managed by Claude Platform's Skills API. Of the API's eight operations, two have paths with no parameter:

```
POST /v1/skills    Create Skill
GET  /v1/skills    List Skills
```

The wizard can therefore open by listing skills or by creating one. The other six operations all include the skill's `{id}` in the path: Get Skill, Delete Skill, Create Version, List Versions, Get Version and Delete Version. Screens built on those six stay disabled until the hostel manager has selected a skill and the wizard has an ID such as `skill_abc123`.